Claude works directly inside Microsoft Word, Outlook, Excel and PowerPoint for legal teams, and Anthropic says it carries context across all four apps. A redline finished in Word therefore doesn't need to be re-explained when it becomes a cover note in Outlook, a closing checklist in Excel or a board summary in PowerPoint. Within Outlook, Claude triages incoming matter work: it flags contract requests, drafts responses and cover notes, and schedules follow-ups.